Logs from a job-hunting agent show an odd session. The agent appeared to look up openings in Denver, yet the job board never received a query, no error was raised, and the following turns went wrong too. The agent runs Claude Opus 5 with thinking disabled.

This is a known occasional artifact of that configuration. With thinking disabled, Claude Opus 5 sometimes writes a tool call into its user-facing text instead of emitting a `tool_use` block, the structured form of a tool call. The turn completes normally, and the call never runs. Because an agentic loop keeps that leaked text in the conversation history, later turns are affected as well. Tool-heavy workloads such as search encounter it most.

The primary mitigation is to keep thinking enabled, the default on Claude Opus 5, and hold token cost down with lower effort levels.